A data engineer named Hye-jin works in the Code tab of Claude Desktop with Auto mode on, under her company's third-party (3P) deployment. Now and then Auto mode blocks a command that she knows she wants, such as a cleanup of her own build folder, and her habit has been to copy it into a separate terminal and run it herself.

Claude Desktop v19.39161.1, dated 2026-12-17, made that detour unnecessary on third-party deployments. It added a permission prompt in the Code tab that appears when Auto mode blocks a command, so that the person can allow it. Hye-jin reads the command in the prompt and allows it if it is what she intended.

The addition had one exception: scheduled runs don't ask. A command that Auto mode blocks during one of Hye-jin's scheduled runs brings up no prompt for her to answer.